Before designing a database table, data engineer Mei-Lin wants to know what she will get back when she asks Anthropic's servers for a version of a Claude artifact. If the answer is only a short preview, she will need a different plan than if it is the whole thing.

She gets the whole thing. In the Claude API's Compliance API, the Download artifact content endpoint, `GET /v1/compliance/apps/artifacts/{artifact_version_id}/content`, returns the full text content of the artifact version named in the path. The endpoint is intended for downloading that content for compliance purposes.

To see a real response, Mei-Lin sets `ARTIFACT_VERSION_ID` to a version's ID and runs:

```bash
curl https://api.anthropic.com/v1/compliance/apps/artifacts/$ARTIFACT_VERSION_ID/content \
    -H 'anthropic-version: 2026-10-21' \
    -H "Authorization: Bearer $ANTHROPIC_COMPLIANCE_API_KEY"
```

She then sizes her column for an entire artifact version's text rather than an excerpt.